**`src/lib/orchestrator.ts` in the Research Desk solutions**

`src/lib/orchestrator.ts` is the solution file for TODOs 1 and 7 of The Research Desk, Anthropic's Claude Managed Agents workshop in the anthropics/cwc-workshops repository. The workshop marks unfinished code with numbered `TODO(workshop-N)` stubs, and this file's finished version covers two pieces: the `user.message` send and the dispatch handler.

| TODOs | File | Contents |
|---|---|---|
| 1, 7 | `src/lib/orchestrator.ts` | `user.message` send, dispatch handler |